**Q: Slow MCP servers are holding up my `claude -p` jobs. Any way around the wait?**

Claude Code 2.1.89 made two changes here. It added `MCP_CONNECTION_NONBLOCKING=true` for `-p` mode, which skips the MCP connection wait entirely:

```bash
MCP_CONNECTION_NONBLOCKING=true claude -p
```

The release also bounded connections for servers supplied through `--mcp-config` at 5 seconds, where Claude Code previously blocked on the slowest server. The first change removes the wait in `-p` mode when you set the variable; the second caps how long `--mcp-config` server connections can hold things up.